**Q: Am I right that a hand-written helper in the Anthropic TypeScript SDK should take the resource ID first, the way the generated methods do?**

Yes. The CLAUDE.md of the `anthropic-sdk-typescript` repository sets that convention for `@anthropic-ai/sdk`: "Like generated methods, a helper takes the resource ID as its first argument." A helper's signature therefore begins the same way as the generated methods on its resource, and any other arguments come after the ID.

A second rule in the same file covers where helper classes are exposed. A helper class is re-exported from the resource that creates it, so when you add one, include that re-export from its resource as part of the change.